**If `onboarded` is false, the HubSpot portal is empty. Correct?**

No, and Anthropic's `crm-autopilot` skill (small-business plugin) specifically warns against that test. The `onboarded` flag returned by `get_user_details` says whether HubSpot's guided setup ran, not whether there is data in the portal. A portal full of contacts can still report:

```
onboarded: false
```

To find out whether a portal is empty, the skill tells Claude to check the contact and deal counts first, in its Step 3. A brand-new portal returns zero contacts and zero deals, and the skill treats that as a setup question to raise with the owner.